**We log model calls per tenant and rotate logs after 30 days. I figured that covers the Cyber Defender Program's logging rule?**

It misses on two points. For Constrained Offerings, the Anthropic Cyber Defender Program Requirements (version 1.0, effective November 16, 2026) require you to log each Program Model invocation so that it is attributable to both the relevant Approved End Customer and the individual user. Tenant-level logging without the user isn't enough.

Retention must be at least 90 days, so a 30-day rotation is too short. Logging also isn't the whole duty: you must continuously monitor the Constrained Offering for misuse. Add user attribution, extend retention to 90 days or more, and keep monitoring running.